# Postmortem: the parser that expected every command to have a result

**Summary.** A logistics assistant built on the Claude API's Messages endpoint with `claude-opus-5-6` raised an exception on some conversations. Its requests included the code execution tool (`code_execution_20250825`) and one client tool, a freight-rate lookup that the team's own server runs.

**What the parser assumed.** In an ordinary code execution response, each command Claude ran is a `server_tool_use` block, those blocks are interleaved with their tool result blocks, and Claude's text closes the sequence. The parser paired every `server_tool_use` block with a result in the same response and failed when it found none.

**Why the assumption usually held.** Code execution is a server-side tool. The API runs the commands itself and passes their output to Claude inside the same request, so the application has nothing to execute and no `tool_result` block to supply for them.

**Why it broke.** In the failing conversations, Claude called the freight-rate lookup alongside code execution. When that happens, the API returns the code execution call without its result. The result turns up in a later response, and only after the application has sent `tool_result` blocks for its client tools.

**A fix that was rejected.** One proposal was to run the unanswered command locally and reply with its output. That misreads who owns the call, because the API still runs it and still delivers the result.

**Changes made.**

1. A `server_tool_use` block with no result is recorded as pending when the same response also contains a client tool call.
2. The application runs the rate lookup and returns its `tool_result` block.
3. The parser looks for the pending code execution result in the later response.